The Trello listing in the Claude marketplace makes two security claims about the link between Claude and Trello. According to the listing, all communication between the two is encrypted for privacy, and it is also authenticated using security best practices. These statements describe the Trello MCP server, which lets Claude work with a user's Trello boards, cards and tasks in natural language.